**Response got cut off at `max_tokens`. Mark it wrong in the eval?**

Mark it as truncated instead. Rows in `results.jsonl`, the per-case results file of the `/claude-api build-eval` layout for Claude apps, have a `status` field with two values. A normal response gets `ok`, and a response that hit `max_tokens` gets `truncated`:

```json
{"status": "truncated"}
```

That snippet shows only the one field, and the row still carries its other fields. The eval report counts the truncated rows, so you can see how many there were, and it excludes them when computing means. A clipped answer therefore doesn't pull the average down as if it were an incorrect one.